**Q: If my repo's `.claude/settings.json` has an `enabledPlugins` block, does it replace my personal list in Claude Code entirely?**

No. Claude Code merges the `enabledPlugins` sources key by key rather than swapping whole blocks. For each plugin id, the value comes from the highest-precedence source that mentions that id. A source that says nothing about an id leaves the lower-precedence value in effect.

Suppose your `~/.claude/settings.json` sets plugins A and B to `true`, and the project file sets only B to `false`. Project settings outrank user settings, so B is off in that repository. A stays on, because the project file never mentions it. The order, lowest to highest, is `--add-dir`, `user`, `project`, `local`, `flag`, `managed`.